**Q: I'm getting a new mobile number next week. How do I move my Claude login codes over, and can it wait until after the switch?**

Don't wait: change it while your current number can still receive texts. To update the number used for Claude's two-step verification:

1. Open claude.ai in a web browser and go to Settings > Account.
2. In the Two-step verification section, click "Change" beside Text message codes.
3. Enter the new number and click "Text me a code."
4. Enter the six-digit code sent to the new number and click "Confirm."

Codes go to the new number from then on. The setting can only be changed shortly after signing in, and signing in again requires a texted code.